"The URL is right, I checked it five times," writes the developer of a truck-fleet maintenance summarizer, whose Claude API calls all come back with 404. He has assumed that a 404 can only mean a wrong address.

In the Claude API, 404 `not_found_error` covers more than an unknown endpoint. It is also the response when the requested model is not found, and when the model exists but is not available to the caller's organization. The error is not retryable, so resending the same call changes nothing.

With the endpoint confirmed, the `model` value is the next suspect. A typo such as `claude-sonnet-4.6` in place of `claude-sonnet-4-6` produces a 404. A nonexistent model and an unavailable one return the same response, with a message starting `model: <id>`. Calling `GET /v1/models` lists the models the organization can use.